**`gateway.yaml` (Claude apps gateway)**

`gateway.yaml` is the conventional name of the single YAML file that configures a Claude apps gateway deployment. Everything the gateway does is defined in this one file. It states where the gateway listens for connections, how developers sign in, where inference requests go, and which policies and telemetry apply. The name is a convention, and the gateway is pointed at the file by its path:

```bash
claude gateway --config /path/to/gateway.yaml
```